**Troubleshooting: context window overflow on the Claude API**

*Symptom: HTTP 400 `invalid_request_error` with the message "prompt is too long".*
The input by itself is larger than the model's context window, the total text the model can work with in one request. Every Claude model rejects such a request in this way. The input has to shrink before it can be accepted.

*Symptom: the request succeeds, but the response ends with `stop_reason: "model_context_window_exceeded"`.*
This is expected behavior on Claude 4.5 models and newer. These models accept a request whose input tokens plus `max_tokens` add up to more than the window. Generation proceeds, and if it runs into the window limit, it halts with this stop reason.

*Symptom: a validation error, even though the input fits within the window.*
The likely cause is a model earlier than Claude 4.5. On those models, the API refuses the request when input tokens plus `max_tokens` go over the window size. To have the request accepted and get the stop reason behavior described above, send the beta header `model-context-window-exceeded-2025-08-26`.

*Symptom: the limit is reached although most of the prompt is cached.*
Tokens in a cached prompt prefix count toward the window in full. Prompt caching affects billing for those tokens only.

*Prevention.*
Call the token counting API before sending messages to Claude. It estimates how many tokens the request will use, which shows whether the input fits and how much room is left for output.